What should the tool list look like on day one? A developer at an accounting-software firm is creating an agent that reconciles invoice files and has no strong opinion yet about individual tools.

Claude Managed Agents has a recommended starting point: enable the prebuilt tools through `agent_toolset_20260401`, disable `web_fetch` and `web_search`, and set `auto` as the toolset's permission policy.

```json
{
  "tools": [
    {
      "type": "agent_toolset_20260401",
      "default_config": { "enabled": true, "permission_policy": { "type": "auto" } },
      "configs": [
        { "name": "web_fetch", "enabled": false },
        { "name": "web_search", "enabled": false }
      ]
    }
  ]
}
```

The agent keeps `bash`, `read`, `write`, `edit`, `glob` and `grep`, which cover work on local invoice files. A web tool is turned on only when the job needs it, for example `web_fetch` if the agent must later read an exchange-rate page from a URL.